**Avoiding a trailing slash on the OAuth issuer in a Python MCP server**

One extra `/` changes an issuer, because issuer comparison goes character by character: `https://auth.example.com` and `https://auth.example.com/` are different values. A server built with the Model Context Protocol (MCP) Python SDK would pick up that slash by converting the authorization server's identifier with `AnyHttpUrl(ISSUER)`. Passing the plain string in a dictionary to `AuthSettings.model_validate` preserves it.

```python
AuthSettings.model_validate(
    {
        "issuer_url": "https://auth.example.com",
        "resource_server_url": "http://localhost:3000/mcp",
        "required_scopes": ["mcp:tools"],
        "validate_token_resource": True,
    }
)
```